The Claude status page, status.claude.com, does not list capacity issues. A capacity issue arises when Claude's infrastructure experiences high demand system-wide, and it represents normal load management rather than a technical problem. For that reason it will not appear on the page, which is used for confirmed service incidents where Claude is unavailable or significantly degraded for all or most users.